**We went fully append-only and some chats still lose reasoning. Did I miss an edit?** *Those chats get handed to a different Claude model when they escalate.*

Possibly not. On models with preserved thinking, such as Claude Fable 5.2 or Claude Opus 5.5, a thinking block's `signature` records both the conversation and the model that produced it. A separate model check decides whether the current model can read the block at all. When a conversation is routed to a model that cannot, that is `model_binding_mismatch`.

A preserved-thinking migration report keeps the two losses apart. History edits go under "Causes found". Your escalated chats belong in "Reasoning lost by routing", where you name the conversations affected and the turns affected, then recommend a routing decision.